During code review on a true-crime history app, a teammate notices that the Ruby call to Claude Fable 5.2 names a backup model for declined requests but carries no beta identifier. The author asks what else is missing.

The server-side refusal fallback for `claude-fable-5-2` takes two pieces, and both belong on the Anthropic Ruby SDK's beta messages call. The first is the beta header `server-side-fallback-2026-07-01`. The second is the list of fallback models, such as `fallbacks: [{model: "claude-opus-4-8"}]`. Fallbacks are opt-in, so a refused request without them just stops. This form applies to providers that have server-side support; on the others, `fallbacks` is left out and the SDK's middleware retries.

```ruby
response = client.beta.messages.create(
  model: :"claude-fable-5-2",
  max_tokens: 16000,
  fallbacks: [{model: "claude-opus-4-8"}],
  messages: [{ role: "user", content: "Summarize this 1920s court case" }],
  betas: ["server-side-fallback-2026-07-01"]
)
```